Automating recurring work in the cloud on Claude Enterprise involves a trade once customer-managed encryption keys (CMEK) are set up. A cloud run can't operate a member's computer, since Computer access is disabled, and it won't show up in OpenTelemetry export, which is disabled for cloud Cowork sessions. The job's name, instructions, and run content are protected by the organization's key. These rules apply to scheduled tasks in the unified Claude experience, where chat and Cowork are combined.